**Hybrid session pattern (Claude Agent SDK hosting)**

The hybrid session pattern hosts the Claude Agent SDK in ephemeral containers backed by a `SessionStore`, an adapter that mirrors session transcripts to durable storage. On startup the container hydrates from the store, and it persists updates back. It spins down during idle periods and spins up again when the user returns. The pattern is best for sessions that span many interactions but sit idle between them, such as a personal project manager with intermittent check-ins, deep research that pauses and resumes over hours, or a customer support agent that loads ticket history across interactions.